A server-side tool on the Claude API can reach its iteration limit before the work is done, and the response then stops partway, waiting to be continued. Go developers who write their own tool loop must notice this and send the request again. Those who use the Go SDK's beta tool runner write no resume logic, because the runner carries on automatically whenever a response ends with the stop reason `pause_turn`.